**Validation rules for an Agent Skill's `name`?**

*Building a lint check for our `SKILL.md` files. Need the exact constraints.*

The `name` field in the YAML frontmatter of `SKILL.md` has four rules:

1. It has a maximum of 64 characters.
2. It must contain only lowercase letters, numbers and hyphens.
3. It cannot contain XML tags.
4. It cannot contain the reserved words `anthropic` or `claude`.

A name such as `testing-code` passes all four. Your linter should reject `Testing Code` for its capitals and space, and `testing_code` because an underscore is not an allowed character. It should also reject `anthropic-helper` and `claude-tools`, which use valid characters but include reserved words. A name of 65 characters or more fails on length.